**Runbook: multi-request report jobs with Claude's code execution tool (Python SDK)**

Use this procedure when a job on the Claude API builds a report in one request and collects it in another.

1. **Record the container.** Whenever Claude runs code, the response has a top-level `container` object with `id` and `expires_at`. Store both values.
2. **Send the ID back.** Placing the `id` in the top-level `container` parameter keeps the next request in the same container. Without it, a request gets a new one.
3. **Do not rely on an earlier output directory.** `$OUTPUT_DIR` belongs to a single `bash_code_execution` call and is empty when the call begins. Only files at its top level when the command ends come back as `file_id` entries in the result's `content` list.
4. **Treat other locations as working space.** A file in `/tmp` is not returned, but it remains in the container, and Claude can copy it out on a later request.
5. **Ask for a listing.** The tool description directs Claude to share files through `$OUTPUT_DIR`, yet the `content` list is never passed to Claude. An `ls` in the same command provides the confirmation.

```python
import anthropic

client = anthropic.Anthropic()
tools = [{"type": "code_execution_20250825", "name": "code_execution"}]

first = client.messages.create(
    model="claude-opus-5-6",
    max_tokens=4096,
    messages=[{"role": "user", "content": "Write and run /tmp/make_report.py to build /tmp/report.pdf"}],
    tools=tools,
)

second = client.messages.create(
    model="claude-opus-5-6",
    max_tokens=4096,
    container=first.container.id,
    messages=[{"role": "user", "content": 'Run: cp /tmp/report.pdf "$OUTPUT_DIR/" && ls "$OUTPUT_DIR"'}],
    tools=tools,
)
```

If the container has expired, a request that references it returns an error. Resend without `container` to get a new container, and build the report again.